**`OTEL_METRICS_EXPORTER=prometheus` and metric units**

`OTEL_METRICS_EXPORTER` selects where Claude Code sends its OpenTelemetry metrics. When `prometheus` is the only exporter listed, Claude Code omits the `USD`, `tokens`, and `s` units so the scrape stays valid Prometheus text format. Metric names such as `claude_code.cost.usage` don't change. Configurations that combine exporters keep the units.

```bash
# Units omitted
export OTEL_METRICS_EXPORTER=prometheus

# Units kept
export OTEL_METRICS_EXPORTER=otlp,prometheus
```